An accountant bringing a new client into Tres Finance wonders whether she must choose start and end dates before the client's on-chain data can be collected. She does not. The `tres-data-collection-commit` skill in the TRES Finance plugin for Claude Code tells Claude to leave `fromDate`, `toDate` and `commitId` out of the `triggerCommit` mutation, which starts a collection run known as a commit, so that Tres picks the defaults during onboarding. Those values are passed only when the user specifically asked for a date range or for a retry of a specific commit.

If she later asks for one period only, Claude accepts `fromDate` and `toDate` as ISO 8601 UTC values and passes them through. It also confirms the range in the summary that it shows her before the mutation runs.